**camelCase or snake_case for the toolset name in TypeScript?**

*Writing the filter for browser calls in TS. Everything in the SDK is camelCase, so it's `block.toolsetName`, yes?*

Only on the driver's side. In the Anthropic TypeScript SDK's beta browser toolset, the driver object has the property `toolsetName`, while the content block in Claude's response keeps the field name `toolset_name`. The comparison therefore mixes the two spellings:

```typescript
const calls = response.content.filter(
  (block): block is Anthropic.Beta.BetaToolUseBlock =>
    block.type === "tool_use" && block.toolset_name === browser.toolsetName
);
```

`browser` is your subclass instance of `BetaAbstractBrowserToolset20260801`, and `response` comes from `client.beta.messages.create`. The type predicate narrows the result to `BetaToolUseBlock` values. This filter belongs in a loop that you write without the tool runner.